**Code review: team usage script**

The Python fragment below builds query parameters for the legacy Claude Enterprise endpoint `GET /v1/organizations/analytics/user_usage_report` (API key with `read:analytics`). `first` is the parsed JSON of the first response.

```python
params = [
    ("starting_at", "2026-09-01T00:00:00Z"),
    ("group_by[]", "rbac_group_id"),
    ("group_by[]", "claude_tag_user_id"),
]
org_total = sum(row["total_tokens"] for row in first["data"])
second_page_params = [("page", first["next_page"])]
```

**1. The two groupings conflict.** `claude_tag_user_id` cannot be combined with `group_by[]=rbac_group_id` or with the `rbac_group_ids[]` filter, so it needs its own query. It returns a Slack user ID such as `U0123ABCDEF`, not a claude.ai user ID. It is null for usage that is not Claude Tag (Claude in Slack) and for Claude Tag usage not attributed to a single user, such as `monitoring` or `proactive` usage that Claude initiated. Per-user rows can therefore add up to less than the Claude Tag total.

**2. `org_total` can be too high.** RBAC groups are teams, and a user who belongs to several contributes full usage to each group's rows. The named-group rows overlap, and their sum can exceed the organization total. Run the same query without `group_by[]` for the true total.

**3. Handle the null group.** A null `rbac_group_id` is the single unassigned row, covering users in no group on that UTC day. Non-null values use the tagged `rbac_group_...` spelling of the activity resources and round-trip as `rbac_group_ids[]` filter values.

**4. Pagination drops parameters.** Send the opaque `next_page` cursor as `page` with every other parameter unchanged, and only while `has_more` is true, because `next_page` is null otherwise. If a cursor expires after a data refresh, the request returns HTTP 410 and the loop must restart from the first page.

**5. Endpoint choice.** If this integration is new, use `GET /v1/organizations/analytics/usage` instead.